**Answering a server's question in the middle of an MCP task**

Sometimes a long-running operation must pause to ask for something, such as a user's confirmation. The Model Context Protocol (MCP) Tasks extension handles this without opening another connection and without the server sending unsolicited messages to the client. While polling with `tasks/get`, the client sees the status `input_required` along with an `inputRequests` map of elicitations or other server requests. It then returns its answers as `inputResponses`, and the method that carries them is `tasks/update`.